A message object in a Compliance API remote session transcript (Claude Enterprise only) has an `id`, a `role` of `user` or `assistant`, a `created_at` value, and a `content` array made of `text`, `tool_use`, and `tool_result` blocks. Its `content_unavailable` flag is `true` when the content cannot be returned at all, for example because it exceeds size bounds.

```json
{
  "id": "csev_01BcDeFgHjKmNpQrStUvWxY4",
  "role": "assistant",
  "created_at": "2026-07-01T17:04:06Z",
  "content": [
    {
      "type": "text",
      "text": "I'll start by reading the spreadsheet...",
      "truncated": false
    }
  ],
  "sent_by_user_id": null,
  "content_unavailable": false
}
```